A prorated amount of Claude API credits immediately, then $200 USD every billing cycle, is what a subscriber gets on moving from the Claude Max plan to the Ultra plan. Someone who subscribes through Google Play may wait longer after this upgrade. In that case, the latest point at which the $200 USD Ultra credit shows up is the next renewal.